Someone handling AI governance with no regular attorney is advised to begin with a regulator's referral service, described as the fastest route and often a way to a free or low-cost first consultation. In England & Wales that is the SRA or Bar Standards Board, in the US the state bar, and in Canada, Australia, Ireland, Scotland or Northern Ireland the Law Society; elsewhere, the jurisdiction's equivalent. Legal aid organizations are suggested for individuals, and SCORE mentors and local law school clinics for small businesses. The advice comes from the `cold-start-interview` skill in Anthropic's ai-governance-legal plugin.